**Q: I saw something called LZ Virtual Mail in the Claude Marketplace. What is it, exactly?**

LZ Virtual Mail is the Claude Marketplace listing for LegalZoom Virtual Mail, a service that digitizes your business and personal postal mail. Its tagline is "Manage your physical mail from anywhere." The listing brings that digitized mail into Claude, so you can find it, understand it and manage it directly in a conversation. "Mail" here means the physical, postal kind that LegalZoom Virtual Mail has turned into digital form. You need a LegalZoom Virtual Mail account to use it.